**`doctor` messages that point to a bad Agent Proxy key**

Three messages on the `API:` line of `claude self-hosted-agent-proxy doctor` mean that the key of Claude Code's self-hosted Agent Proxy is wrong, expired, revoked, or not recognized:

* `refused the agent proxy key`
* `this key doesn't match our records`
* `refused to trade the agent proxy key`, when the reason is a revoked key or token or an unrecognized key

For any of them, replace the Agent Proxy key, then restart the proxy.